**Decision Guide: Scheduled Skill or Plain Prompt? Lessons from Anthropic's BDR Team**

Anthropic's business development reps (BDRs) handle some work with Claude skills and some with prompts. The cases below come from BDR John Albert's August 7, 2026 account of his team's practice.

**Does the work recur across a whole book of accounts?** Albert's answer was a skill that runs overnight as a scheduled task. He works upwards of a hundred accounts at any given time, and the skill prospects across all of them, noting things such as current contacts, how the account uses Claude today, and relevant signals. Each morning he gets a brief, a score, and an outbound play per account. The skill keeps a small memory file and ledger to avoid repetitive or duplicative work, and every BDR's feedback on the results goes back into it. Albert says that feedback makes the workflow more useful over time.

**Is an account executive (AE) asking a one-off data question?** For a request such as usage trends on a top account, Albert says the team is a prompt away from a descriptive dashboard.

**Is the goal to find accounts worth contacting?** Albert runs an "undiscovered usage" prompt, one of his favorite workflows. It considers an AE's full book and surfaces account-level usage signals where no sales opportunity exists yet, often a great cue to start outreach in his view.

**Is there no skill for the request?** An AE asked Albert which accounts in his book might attend an upcoming Claude Code for Data Engineering webinar. Albert had no skill for it and found a prompt was enough. Claude checked usage data and CRM history, scored each account against the team's ideal customer profile, and flagged the best fits with contacts worth inviting.